A business analyst at a pharmaceutical firm is drawing a bar chart of monthly usage for Slack, Office and research tools, and has labelled every bar "last 30 days". One of those labels is wrong.

His data comes from Get Activity Summaries (`GET /v1/organizations/analytics/summaries`), the Claude API endpoint available to Claude Enterprise organizations with a `read:analytics` API key. Its monthly fields do not all share one window. `claude_tag_monthly_active_user_count`, the count of Slack users active in Claude Tag, looks back over a 28-day rolling window. By contrast, `office_agent_monthly_active_user_count` for Claude in Office and `science_monthly_active_user_count` for Claude Science each use a 30-day rolling window.

He should relabel the Claude Tag bar as 28 days and keep 30 days on the other two. The Office and Science fields appear only while the per-product breakdown is enabled for the organization.